Sometimes the interface of an embedded Zoom meeting appears, yet the join fails. In a Meeting SDK Web Component View integration, the things to inspect in that situation are the role, the ZAK (used for host start flows), the password field and the validity of the meeting data. That diagnosis, written as "UI loads but cannot join -> wrong role/ZAK/password field or invalid meeting data", belongs to the fast decision tree of the Zoom plugin's preflight runbook in Anthropic's knowledge-work-plugins repository.